**Our self-hosted Claude Managed Agents settings file has a `console:` section already. YAML lets me add a second one just for `url`, doesn't it?**

The server won't accept that. A settings file with two `console` sections stops the self-hosted Claude Managed Agents server from starting. Keep one section and add `url` beside whatever is already in it:

```yaml
console:
  url: https://cma.example.com
  # your existing console settings stay here
```

`console.url` is the address that risk detection alert emails link to. Make sure you edit the right file, too: if you use the quickstart's mock sign-in provider, the settings file is `compose.config.oidc.yaml`.